Terms that your company accepted in the past may or may not cover zero data retention (ZDR) for the customers you serve with Claude on Amazon Bedrock. Whether you can offer ZDR at all is also an open question at the start. Both go to your Anthropic account team before you begin setup, together with the AWS accounts you intend to use. Suppose you plan on three accounts and one serves Claude Fable: say so, and hold off on opting that account in until you have the team's answer.